**My MCP servers are defined in two JSON files. I assumed Claude Code accepts only one config file, so I have to merge them first. Do I?**

No merge is needed as of Claude Code 1.0.73, which added support for multiple MCP config files. List the files one after another following the flag:

```
--mcp-config file1.json file2.json
```

The same release made a second MCP change that you may find useful when connecting those servers: you can press Esc to cancel an OAuth authentication flow. Both the multi-file form of `--mcp-config` and the Esc cancellation date from version 1.0.73.